**Memory in the sandbox-per-session pattern for Managed Agents**

The sandbox-per-session pattern runs each self-hosted Claude Managed Agents session in its own sandbox. For memory stores, which are in beta on the Claude API, the pattern requires that the sandbox image include a writable `/mnt/memory`. Bind-mounting the memory directories to the host is unnecessary, because the lasting copy of every memory is held by the memory store itself.